Because Anthropic reads from and writes to a customer's bucket out of Anthropic's own regions, the customer's network transfer costs can be affected. Location is settled up front: before starting, the team picks a cloud account and a supported region on either Google Cloud Storage or Amazon S3. An AWS team without a preference has Anthropic's recommendation, `us-east-1`. This decision is part of planning Enterprise Frontier Safeguards (EFS) on Claude Platform, currently a beta.